# Multiplayer agents and single-player AI

Claude Academy's course *Building Effective Human-Agent Teams* separates AI tools into two kinds. A **single-player agent** works as an extension of the one person using it. It carries that person's credentials, and what it knows is what that person knows. A **multiplayer agent** is a different kind of tool, one that a whole team works with.

The course names three key capabilities that make an agent multiplayer:

1. **Its own identity and credentials.** The agent does not borrow a user's sign-in.
2. **Shared memory.** The agent has a memory of its own, and that memory builds up over time from each person who works with it.
3. **Shared context.** The agent has context that can be shared across the team or with other agents.

Taken together, these three capabilities are what let humans and agents work toward a goal they hold in common.

The contrast is clearest when the two kinds are compared on knowledge. A single-player agent's knowledge is tied to one user, because the agent is that user's extension. A multiplayer agent's memory has many contributors. If a designer works with it on Monday and an engineer works with it on Wednesday, both of them add to what it remembers.

A student of the course should be able to recite the short version: identity and credentials of its own, shared memory, shared context.